**Q: I've got a spare Linux VM with Docker and an old cosign 2 binary on it. Good enough to deploy the MCP tunnel stack for Claude Enterprise?**

The VM is the right kind of machine, but cosign 2 is too old. A Docker Compose deployment of the tunnel stack needs all of these:

* A Linux host or VM with Docker Compose 2.24 or later
* A user with access to Docker and `sudo`
* cosign 3 or later
* OpenSSL 3

Upgrade cosign before you start, since it's the tool that checks the release's signatures and provenance ahead of each install or upgrade. Confirm the Docker Compose and OpenSSL versions on that VM as well, and make sure your account has both Docker access and `sudo`.